An upgrade checklist that says "refresh all secrets" needs an exception for MCP tunnels in Claude Enterprise. On release 3.0.0 or later, one credential carried by some research preview tunnels must not be rotated for the upgrade, because every tunnel client that uses it would be disconnected. That credential is the Beta token, shown on the tunnel's page in **Organization settings > Tunnels**.